Priyanka, a finance systems developer, has written instructions teaching Claude her team's ratio analysis. Her file opens with an ordinary heading, "Financial Ratio Calculator (Team Edition)", and goes straight into the steps, with nothing at the top that formally labels the package.

For a custom Claude skill, the main file `SKILL.md` must include YAML frontmatter, a block of metadata fields. Two fields are required. The `name` is lowercase alphanumeric with hyphens and can be up to 64 characters. The `description` briefly says what the skill does and can be up to 1024 characters. Her heading has capitals, spaces and parentheses, so it cannot serve as the name. Valid field values would be:

```yaml
name: financial-ratio-calculator
description: Calculates and explains financial ratios using the team's method.
```

These two fields are the skill's metadata, which is always visible to Claude, while the instructions load when relevant.